**Labeling each request in a batch**

Every request inside a Claude API Message Batch needs its own label, a string chosen by the developer. No two requests within one Message Batch may use the same label; uniqueness is required across the requests of that batch. Values such as `"request-1"` and `"request-2"` satisfy the rule. Because results may come back out of request order, this label is how a result is identified, and its field name is `custom_id`.